**I run engineering at an edtech shop and I'm wary of generated output. Does anything Claude produces at Super Teacher go straight to kids?**

No. Super Teacher set a safety bar requiring that no code or content reach children without explicit human review and approval. Founder Tim Novikoff put the software side of the rule this way in Anthropic's case study: "No code goes into production without explicit human review and approval." The requirement shaped what the team was looking for. It needed a way to rapidly produce engaging lessons and interactive games for its elementary school tutoring platform while keeping that standard, and it uses Claude for initial code and first drafts that people then review.